**Lab exercise: routing an MCP tunnel to a server on loopback**

You have a test MCP server that the tunnel proxy should reach at `127.0.0.1`, and you want to try it through an MCP tunnel on Claude Platform (research preview). The proxy is the component that forwards tunnel requests to upstream MCP servers.

1. Leave the proxy's upstream settings at their defaults and send a request through the tunnel. The proxy refuses to dial the server and writes a line of the form `IP validation failed: <ip> is not a private address`. That message appears whenever an upstream hostname resolves outside the three RFC1918 private ranges, and the loopback block `127.0.0.0/8` is not one of them.

2. Open `config/mcp-proxy.yaml` and add an explicit allowlist:

```yaml
upstream:
  allowed_ips:
    - 10.0.0.0/8
    - 172.16.0.0/12
    - 192.168.0.0/16
    - 127.0.0.0/8       # loopback, for local testing only
```

3. Restart the proxy with `docker compose restart mcp-proxy` and repeat the request.

Look at the first three entries. They repeat the ranges the proxy trusted before you touched anything, and they need repeating: a configured `upstream.allowed_ips` takes the place of the RFC1918 default and does not add to it. A list holding only `127.0.0.0/8` would admit the test server and shut out any other upstream MCP server sitting at a `10.x`, `172.16`–`172.31` or `192.168.x` address.

The fourth entry is meant for local testing only. Remove the loopback line before this configuration is used anywhere else.